**The four-step method for creating a tool's JSON schema**

The four-step method is a simple way to create a JSON schema for any tool function used with Claude on Amazon Bedrock. A JSON schema tells Claude what arguments a function expects. The steps, for a Python function, run in this order:

1. Write a dictionary of the function's keyword arguments with sample data.
2. Convert the dictionary to JSON.
3. Generate the schema from that JSON with an online converter.
4. Add descriptions to each property.